Suppose you decide partway through a project that Claude Code should remember a new rule, such as a naming convention. You can tell Claude to write it into CLAUDE.md, the file that is automatically included as context in later conversations:

```
Add "Always use descriptive variable names" to CLAUDE.md
```

If you would rather make the edit by hand, the Claude Code command that opens your CLAUDE.md files for editing is `/memory`.